**Prefill limits: whitespace and `output_config.format`**

A prefill is a final `assistant` message in `messages` that Claude continues. On Claude 4.5 and earlier models, the Messages API returns a 400 error for a prefill in two cases. The first is a prefill that ends with whitespace: `The answer is (` is accepted, but the same text with a space at the end is not. The second is a request that also sets `output_config.format`, the structured outputs setting. Each 400 error includes a `message` that states the cause.